**`workspace_geo`**

`workspace_geo` names the geographic region for workspace data storage in a Claude API Workspace's `data_residency` configuration. It has a single possible value, `"us"`, which is also what a Create Workspace request (`POST /v1/organizations/workspaces`) gets by omitting the field. The setting is immutable after creation, so it stays fixed once the Workspace exists. It covers storage, while the sibling fields `allowed_inference_geos` and `default_inference_geo` cover inference.

```json
{
  "name": "Workspace Name",
  "data_residency": {
    "workspace_geo": "us"
  }
}
```